The incident is over, and a developer wants the sessions that were turned away during the halt to respond again. In openshell-policy, a reference in anthropics/claude-quickstarts, a session refused under a stop is left with a work item in `stopping` and an open tool call at the Claude Managed Agents API.

`agentpolicy stopped`, the dispatcher's check, records each refusal as a `refused` ledger entry naming the session's environment. `agentpolicy resume`, with the operator's API credential, reads each covered session's work item, force-stops those still `stopping`, and sends each of those sessions `user.interrupt`, which closes the open tool call. Each step gets a `release` entry. The session's next message then runs.

The interrupt cuts off no work, because no worker serves a refused session. `resume` finds the sessions through the ledger because listing work items is the worker's route.